**Q: If the Claude Agent SDK validates the reply against my schema, should my Python code still guard against a missing verdict? And what default makes sense?**

The Claude Cookbook's scheduled repository reviewer still guards the two fields that its code acts on, `verdict` and `findings`, at the point of use. A missing or unrecognized verdict reads as `concerns`, the state that draws attention. When `findings` is not a list, no ids come back rather than a partial guess.

```python
def sequence_of(value):
    match value:
        case [*items]:
            return items
        case _:
            return []

def verdict_of(payload):
    match payload:
        case {"verdict": str(value)} if value in VERDICT_VALUES:
            return Verdict(value)
        case _:
            return Verdict.CONCERNS

def finding_ids(payload):
    ids = []
    for finding in sequence_of(payload.get("findings")):
        match finding:
            case {"id": str(finding_id)}:
                ids.append(finding_id)
    return ids
```

`Verdict` is the reviewer's verdict type, and `VERDICT_VALUES` holds its recognized values. On malformed input, `verdict_of({})` gives `concerns` and `finding_ids({"findings": "not-a-list"})` gives `[]`.